Olu is building a Go sync service with one create, read, edit, list and remove routine for each kind of record. The routine compiles for credentials and for domains, but the edit step fails to compile when he copies it for targets.

The failure reflects how the Anthropic Go SDK shapes the beta Claude Tag bundle resources. `client.Beta.Organization.ClaudeTag.Bundles.Targets` has four methods and no `Update`, while the bundle's `Credentials` and `Domains` resources each have five.

| Resource | Methods |
|---|---|
| `Credentials` | `New`, `Get`, `Update`, `List`, `Delete` |
| `Domains` | `New`, `Get`, `Update`, `List`, `Delete` |
| `Targets` | `New`, `Get`, `List`, `Delete` |

Olu therefore removes the edit step from the targets routine and builds it only from `New`, `Get`, `List` and `Delete`. His credential and domain routines keep their `Update` calls unchanged.